Most model IDs that can return JSON matching a developer's schema on Claude Platform are undated, as `claude-sonnet-4-6` and `claude-opus-5-6` are. Exactly two have a date appended, one from the Haiku family and one from the Opus family. The dates look alike but differ, so they are easy to swap by mistake. For the structured outputs feature, those dated IDs are written `claude-opus-4-5-20251101` and `claude-haiku-4-5-20251001`.